A wine importer's back office has Claude write tasting notes for its whole cellar in one long response. The developer's continuation code wakes up only when the output limit is hit, so jobs that stop for any other reason are thrown away and rerun from the top.

With Resumable Messages, the beta Claude API feature (header `resumption-2026-10-08`) that spreads one assistant turn over several requests, three kinds of stop can end in a pause with a resumption token. The response can reach `max_tokens`, it can run into the server timeout, or it can stop with `pause_turn`. The importer's code covers only the first.

A better check looks for the token in `stop_details.resumption`. When it is there, the client sends the complete blocks back with it and Claude continues. A token isn't guaranteed: the API can pause the turn, and a short response might get none.